Later runs of the MCP tunnel setup component should see the token version chosen during the most recent rotation. In a Docker Compose deployment of MCP tunnels on Claude Platform (research preview) with programmatic access, that persistence comes from where the value is written. You don't pass it as a command-line argument at rotation time. You open `docker-compose.yaml` and change the `setup` service's `--token-version` argument there.